An IT director's company has run on AWS for years, and he would like to add generative AI through the infrastructure his team already knows. Cox Automotive was in a similar position. As a long-time AWS customer, it found that accessing Claude models through Amazon Bedrock significantly streamlined its generative AI deployment, according to Anthropic's case study. Ben Flusberg, Cox Automotive's Chief Data Officer, put it this way: "Integrating Claude through our established technology infrastructure made everything easier." Through Amazon Bedrock the company had Sonnet and Haiku models available via API, and it could select Claude 3.5 Sonnet for complex tasks while using Claude 3.5 Haiku for high-volume, rapid-response scenarios.